Teams planning how long they can depend on `claude-mythos-5-1` can count on it not being retired before September 1, 2027. That commitment runs a year from the launch date of September 1, 2026. The model behind the ID, Claude Mythos 5.1, is listed with a status that combines its active state with its access condition: Active (verification required).